When an agent searches with the worker's `grep` tool on a self-hosted Claude Managed Agents server, ripgrep carries out the search. When a sandbox starts on Kubernetes, its startup checks call `nc`, and that build has to handle IPv6 along with the `-z` and `-w` options. Add `curl`, `jq`, and Git at version 2.38 or newer, and you have the package list for your own sandbox image, where `nc` is required on Kubernetes only.